Arjun has already turned his company's database tools into vectors, and now he is stuck on what happens when Claude asks for a capability in plain words. The Claude Cookbook's Python recipe "Tool search with embeddings" lays out semantic tool search in three steps. First, embed Claude's natural-language query into the same vector space as the tools. Second, compute cosine similarity, a measure of closeness in meaning, between the query vector and each tool vector. Third, sort tools by score and return the top N matches.

```python
query_embedding = embedding_model.encode(query, convert_to_numpy=True)
similarities = np.dot(tool_embeddings, query_embedding)
top_indices = np.argsort(similarities)[-top_k:][::-1]
```

`embedding_model` is the SentenceTransformer `all-MiniLM-L6-v2` model that also produced `tool_embeddings`, and `top_k` is N. The dot product equals cosine similarity here because the embeddings are normalized. Arjun then maps `top_indices` back to his tool definitions.